Anthropic's list of MCP (Model Context Protocol) connectors relevant to financial services firms groups them by the data they give Claude access to. Industry research and expert networks are covered by GLG, Guidepoint, IBISWorld and Third Bridge. News and real-time feeds are covered by Aiera and MT Newswires. Diligence and data rooms are covered by Chronograph, Egnyte and SS&C Intralinks. Productivity and collaboration are covered by Asana, Box, Google Workspace, Microsoft 365, SharePoint and Slack.